**What kinds of bugs is Claude Security going after?**

Anthropic's Claude Security concentrates on high-severity vulnerabilities. The categories Anthropic names include memory corruption, injection flaws, authentication bypasses, and complex logic errors that pattern-matching tools typically miss. Anthropic also singles out one strength. It says Claude Security is particularly effective with context-dependent vulnerabilities, the kind that can be found only by understanding code across multiple files. The named categories are examples of the product's focus, and Anthropic does not present them as a complete list.